**The agent reads the docs host but not the API host**

An agent fetches pages from `docs.example.com` without trouble, yet `api.example.com` and `example.com` are refused. In Claude Managed Agents (beta header `managed-agents-2026-04-01`), that pattern fits a `web_fetch` entry whose `allowed_domains` holds only `docs.example.com`. A listed name reaches itself and its subdomains, never its parent or a sibling. Listing `example.com` instead covers all three hosts. Capitalization is not the cause, because hostnames are compared case-insensitively. `blocked_domains` and the `web_search` lists use the same matching.